`works native, fails Unity` is the label that the Video SDK Token Contract Test Spec, part of the partner-built Zoom plugin for Claude, gives to a failure in which joining succeeds on native Zoom Video SDK clients but not on Unity. The spec's diagnostic for it is to validate that the wrapper supports the same join and token expectation for the version in use.